**Auto mode (Claude Code)**

Auto mode is a permission mode in Claude Code in which a classifier model reviews actions instead of you. As a result, Claude Code runs most actions without asking. It still asks you first when an action matches one of your explicit ask rules. The classifier looks for scope escalation, untrusted infrastructure, and prompt injection, and it blocks the actions that it judges risky.